`ErrorType` classifies Claude API errors in the Claude Java SDK, with values such as `RATE_LIMIT_ERROR` and `OVERLOADED_ERROR`. Code obtains it from a caught `AnthropicServiceException` by calling `.errorType()`. The return type is `Optional<ErrorType>`, so the value is unwrapped before use, for instance with `.ifPresent(...)`. It exists for programmatic error classification.

```java
try {
    client.messages().create(params);
} catch (AnthropicServiceException e) {
    e.errorType().ifPresent(type ->
        System.out.println("Error type: " + type));
}
```